**Two workers, one refresh, one stale token**

Imagine that one process in your app refreshes a customer's OAuth tokens while another keeps the old access token in memory. Under Claude Platform's linked billing beta, the refresh revokes that older token, so the second process's next Claude API call fails with a 401 `authentication_error`. Its `error.message` may include "revoked," but that alone doesn't show that the customer's connection, the record tying their Claude organization to your user profile, has ended.